During a weekend hackathon, a Java team building a houseplant-care assistant has an hour to prove that their backend can ask Claude something and show the answer.

Four steps in the Anthropic Java SDK cover the round trip. Create a client, describe the request in a `MessageCreateParams` object, send it, and walk through the content of the `Message` that comes back.

```java
AnthropicClient client = AnthropicOkHttpClient.fromEnv();

MessageCreateParams params = MessageCreateParams.builder()
    .maxTokens(1024L)
    .addUserMessage("Why are my fern's leaves turning brown?")
    .model(Model.CLAUDE_OPUS_5_6)
    .build();

Message message = client.messages().create(params);

message.content().forEach(contentBlock ->
    contentBlock.text().ifPresent(textBlock -> IO.println(textBlock.text())));
```

`fromEnv()` reads settings such as `ANTHROPIC_API_KEY`. `Message`, `MessageCreateParams` and `Model` are imported from `com.anthropic.models.messages`. The snippet follows the JDK 25 style, so on an earlier JDK the team swaps `IO.println` for `System.out.println` and places the code in `public static void main(String[] args)` within a class.